**Letting users sign in from both hosted Claude apps and Claude Code**

To make OAuth sign-in to an MCP (Model Context Protocol) server work across Claude's apps, the developer permits two callback destinations. Claude Code needs a loopback redirect to be allowed. The hosted surfaces of Claude need the following address to be allowed:

```
https://claude.ai/api/mcp/auth_callback
```

Both belong among the server's allowed redirect URIs, which is one of the OAuth settings to check against Claude's client.